**Designing an admin "override" button for calls that `auto` denied. Will the API support it?** The idea is that a supervisor reviews the denial and pushes the call through.

It won't. When the Claude Managed Agents (beta) server denies a call under the `auto` permission policy, your client cannot override the decision. A `user.tool_confirmation` event for that call is rejected with a 400 error, because confirmations are accepted only for events whose `evaluated_permission` is `ask`.

After such a denial, the agent receives an error tool result and the session keeps running. If supervisors should be the ones deciding on a tool's calls, configure `always_ask` on that tool. Each call then waits for approval, and your button can send `"allow"` or `"deny"`.